**An open-air cinema needs a place and a sensible unit**

The assistant of an open-air cinema checks conditions before screenings. Its developer has written sentences in the prompt pleading for a city every time and for no temperature units that the backend can't handle.

Both rules belong in the tool's `input_schema`, the JSON Schema object that defines a Claude API tool's parameters. Listing a parameter in `required` makes it mandatory. An `enum` limits a parameter to fixed values.

```json
{
  "name": "get_weather",
  "description": "Get the current weather in a given location",
  "input_schema": {
    "type": "object",
    "properties": {
      "location": {
        "type": "string",
        "description": "The city and state, e.g. San Francisco, CA"
      },
      "unit": {
        "type": "string",
        "enum": ["celsius", "fahrenheit"],
        "description": "The unit of temperature, either 'celsius' or 'fahrenheit'"
      }
    },
    "required": ["location"]
  }
}
```

Here `location` must be supplied. `unit` is absent from `required`, so it may be left out, but when present it has to be `celsius` or `fahrenheit`. Each property also carries its own `description`.